**What Claude Code is and how a first session begins**

Claude Code is Anthropic's product for building software with Claude. Its scope covers four activities that make up much of a developer's work: planning a change, writing it, debugging it, and shipping it. A developer can use it for these activities wherever they code.

The product is an agentic coding tool, and its home is the developer's terminal. A person who wants Claude's help with software work and who spends the day at a command line is therefore working in the place where Claude Code lives. Because the tool spans planning through shipping, someone tracking down a bug and someone preparing a new feature for release are both using it for its intended purpose.

Getting from nothing to a working session takes three steps on the first day:

1. Install Claude Code.
2. Sign in.
3. Ship a first change.

The sequence ends with a shipped change, so installation and sign-in are only two thirds of the first day. Shipping is also the last of the four activities that Claude Code is built for, which means a newcomer who completes the three steps has already used the product for one of its main jobs. Claude Academy lists this path under the title "Your first day" and links to it at code.claude.com.